**Bounding boxes as Claude vision output**

A bounding box is a rectangle, given as coordinates, that encloses one region of an image. Claude can locate regions in an image sent through the Claude API, label them, and return a box for each. Tables, form fields, chart elements and UI components are typical targets. The boxes serve OCR pipelines, form extraction, chart parsing and UI element location, along with any other task where code must act on one specific part of an image.